**`claude_code_self_hosted_runner_session_queue_wait_seconds` and secret expiry monitoring**

`claude_code_self_hosted_runner_session_queue_wait_seconds` is a metric that reports how long sessions waited for a runner. Claude Code 2.1.346 (December 11, 2026) added it to the `/metrics` of each self-hosted runner. The release gave the self-hosted runner two aids for its environment secret as well: a warning written to the log once a day, beginning 30 days before the secret expires, and a metric with the secret's expiry time.